`/law-student:case-brief` is the first task that the `cold-start-interview` skill suggests at the end of its capability list, in the law-student plugin of Anthropic's claude-for-legal repository. The suggestion is to run it on the next case the student has to read, because doing so shows whether the brief format matches how the student actually studies. As an alternative, the skill has Claude say, "Or tell me what's on your plate and I'll pick."